`moderate_message(message, unsafe_categories)` is Anthropic's example Python function for content moderation with the Claude API. Its prompt defines the application's moderation needs so that Claude can interpret them correctly. The prompt asks whether the message warrants moderation, encloses the message in `<message>` tags and lists the unsafe categories, one per line, inside `<categories>` tags. The opening portion, before the response format instructions, reads:

```python
unsafe_category_str = "\n".join(unsafe_categories)

assessment_prompt = f"""
Determine whether the following message warrants moderation,
based on the unsafe categories outlined below.

Message:
<message>{message}</message>

Unsafe Categories:
<categories>
{unsafe_category_str}
</categories>
"""
```